**Which locations can Claude never delete with PowerShell's removal command?**

Your home directory, a drive root like `C:\`, a folder directly beneath a drive root like `C:\Users`, the filesystem root and the directories directly beneath it all share one treatment in Claude Code's PowerShell tool. A removal targeting any of them is refused immediately, with no question put to you. Switching permission modes does not change the answer: Manual (`default`), `acceptEdits`, `plan`, `auto`, `dontAsk` and `bypassPermissions` all end in a denial. Claude Code calls these locations system paths, and the refusal is the system-paths case of its `Remove-Item` check.